The Function Health connector is intended for members of Function, the lab testing service, who are interested in asking health questions in Claude. Its availability has two conditions, plan and location: the user must be on Claude Pro, Max, or Ultra, and must be in the United States. A Function member who meets both conditions can connect it and ask Claude about their lab results.